**Withdrawing a provisioning link before it is filled**

An organization owner who generated a one-time provisioning link for a Claude Code agent proxy profile can revoke it while it is still unfilled, meaning the teammate has not submitted a credential through it. The Compliance API notes which link was withdrawn in `link_id` and which profile it was aimed at in `profile_id`. Results from `GET /v1/compliance/activities` show this event under the type `ccr_agent_proxy_provisioning_link_revoked`.